Dynamic filtering lets Claude trim search results with code before they enter its context window, and it changes data handling eligibility. Tool versions that use it fall outside Legacy ZDR, EFS ZDR and HIPAA readiness by default; these are `web_search_20260209` and later. The web search tool as a feature is otherwise listed as eligible for HIPAA readiness and for zero data retention (ZDR), where restrictions apply to Covered Models.